How many conversations did you have with Claude, which day was the busiest, and at what hour did your use peak? Claude's monthly recap answers all three with headline stats for total conversations, most active day, and peak hour. A daily activity chart beneath those numbers displays the spread of your conversations over the period. Together the stats and the chart make up the section called "Your time with Claude." You can view it on a Free, Pro, Max, or Ultra plan as long as memory is on.